**Giving an artifact Anthropic's look-and-feel**

Any sort of artifact that may benefit from Anthropic's look-and-feel can be styled with the company's official brand colors and typography through a dedicated skill, a SKILL.md file of instructions for Claude. The situations named for using it are those where brand colors or style guidelines, visual formatting, or company design standards apply. The skill is called `brand-guidelines`, and Anthropic presents it as example #2 in "How to create Skills: Key steps, limitations, and examples," dated November 19, 2025.